**Briefing: general availability of MCP elicitation in Claude and Claude Code**

Anthropic used the Claude changelog to announce that elicitation, a capability of Model Context Protocol (MCP) servers, had become generally available. The entry was titled "MCP elicitation is now generally available."

*What elicitation is.* An MCP server that uses elicitation does not have to run a call from start to finish without hearing from the person involved. It can stop partway through and ask the user for input. The request takes one of two shapes: the server shows a form, or it sends a link. The call is paused rather than abandoned, so the server picks up from the point where it left off.

*Where it became generally available.* The announcement covered two products, Claude and Claude Code, and three plans: Pro, Max, and Ultra.

*Where the rollout was incomplete.* At the time of the announcement, Team and Enterprise organizations were in a different position. Anthropic described elicitation as rolling out to them, which set them apart from the three plans named as generally available.

*The condition that applies everywhere.* Availability on a plan is only part of the picture. Anthropic qualified both groups with the same phrase, "with servers that support it." A user on Max and a member of an Enterprise organization that the rollout has reached both depend on the MCP server they are using to support elicitation.